**Q: Claude Cowork product guide: developers only, I assume?**

No. Anthropic wrote the Claude Cowork product guide for analysts, PMs, operators, researchers, marketers and recruiters. It also addresses anyone else whose day is spent moving information between systems, so the audience is defined by the kind of work a person does as much as by job title. Developers are not among the roles it names. That readership fits the product the guide covers: Claude Cowork is a version of Claude that reads and writes files on your computer, uses your connected work apps, and carries out multi-step tasks for you.